A genealogy service transcribes old parish registers with Claude. Its developer wrote a rule of thumb on the team wiki: anything sent to `api.anthropic.com` leaves a record if Anthropic staff look at it. The service makes live calls, runs overnight batch jobs, uploads scans as files, and its engineers use Claude Code with an API key.

The hostname is not the test. Access Transparency, which writes an `anthropic_access` event for each human view of covered content, covers prompts, completions, and data directly embedded in the API inputs on the Claude API. Claude Code traffic under an API key is covered as Claude API traffic.

The Message Batches API and the Files API are not covered, as is also the case under zero data retention (ZDR). The corrected wiki lists live calls and Claude Code as covered, and the batch jobs and uploaded files as not covered.